**499 valid requests, one rejected batch**

Of 500 requests in a Claude API batch, 499 can be perfectly valid and the batch still comes back as a 400 `invalid_request_error`. That happens when the remaining request asks for server-side fallback, the beta that retries refusals on another model, which batch requests don't support. The field responsible is `fallbacks`. Take it out, and handle requests that get refused in the batch with a separate retry.